When the agent that a Claude Managed Agents session runs calls in another agent, or the session's advisor is consulted, a new multiagent thread opens and `session.thread_created` is sent. If an agent in that multiagent interaction stops to wait for input, the webhook is `session.thread_idled`. Workflow runs are covered too in this beta feature: every thread of such a run emits these two events and `session.thread_terminated`.